With a modest budget for website work, a moving company's owner wants to see which fixes pay off most for the least labor.

The seo-ai-visibility skill in Anthropic's Small Business plugin has an audit checklist that rates eight common fixes on impact and effort. Three are high impact and small effort: unblocking crawlers (programs that fetch pages automatically) that were accidentally disallowed, correcting wrong or contradictory facts, and adding schema.org structured data, a machine-readable markup. Small effort means one file or field in under an hour.

Two are medium impact and small effort: publishing llms.txt, and fixing titles and meta descriptions.

The remaining three are all high impact but differ in effort. Claiming and completing business listings takes medium effort. Rewriting thin or unanswering content takes large effort. For content that only renders in JavaScript, the effort varies.